A user of the Claude for Manufacturing plugin may see "The Quality Register was not updated" next to a Quality page that appears in the conversation and lists a single nonconformance report, the one under investigation. One cause is that the `Artifact` or `ArtifactData` tools were not available. The loss is limited to the register, since the root-cause investigation and the 8D corrective action report come out unchanged. This fallback is specified by the plugin's `root-cause-capa` skill.